# Briefing: read-only attributes of a Claude Tag Slack channel in Terraform

**Subject.** `anthropic_beta_claude_tag_slack_channel` belongs to the Anthropic Terraform provider, which is in public beta and has the source address `anthropics/anthropic`. The resource stands for a Slack channel set up for Claude Tag, carrying the settings stored on that channel or, with `include_inherited`, the settings that apply in it. Four of its attributes are read-only.

**`id`.** The channel's identifier begins with `slch_`. It is stable for as long as the channel stays set up, with one exception: a channel that is not configured can be given a new one. Removing a channel and setting it up again also yields a new identifier. The superseded ID goes on returning 404, so the current one has to be found through a lookup by the channel's Slack identifiers.

**`created_at`.** This is the time the channel was set up, whichever route was used. It is tied to the identifier and stays fixed for as long as `id` does.

**`updated_at`.** This records when Claude Tag's record of the channel last changed. Every change to a setting moves it, but it can also move when something changes that no response holds. A later value is therefore a signal to read the channel again, and it does not establish that a setting changed. Attaching or detaching a Bundle does not move it by itself.

**`sources`.** For each setting, this names the settings level that the value in `settings` comes from.